Creating Greenhouse records in bulk is possible through Claude for several record types. Hiring records are covered by `bulk_create_candidates`, `bulk_create_jobs` and `bulk_create_openings`, while `bulk_create_users`, `bulk_create_custom_field_options` and `bulk_create_blocked_spam_sources` cover users, custom field options and blocked spam sources. The Claude marketplace lists these six tools for the official Greenhouse MCP server, the connector linking Claude with a Greenhouse recruiting workspace.